**`source` field on Claude search results: URL only?**

Any stable string is accepted. A URL is one valid choice for `source` in a `search_result` block (the Claude API content block for your own retrieved text), and an internal identifier such as `kb://article-1234` is equally valid. That lets you send documents that were never published on the web. Pair the identifier with a descriptive `title`, because an enabled citation carries both values:

```json
{
  "type": "search_result",
  "source": "kb://article-1234",
  "title": "Troubleshooting Guide",
  "content": [{"type": "text", "text": "Check the configuration settings first."}],
  "citations": {"enabled": true}
}
```

Choose an identifier that stays the same for a given document.